**Q: Hi all, our Claude Ship page says "Steward cannot start on pull requests" and nothing is happening on any of our PRs. Did we break the GitHub setup somehow?**

That message is about money, not GitHub. Usage credits pay for the work of PR Steward, the feature that pushes commits to pull requests to address review feedback and attempts to fix failing checks. When your organization has no usage credits left to spend, PR Steward doesn't start, and the **Claude Ship** page shows **Steward cannot start on pull requests**.

To fix it, add usage credits or raise the limit on the **Usage** page, which is **Organization settings > Usage** on claude.ai. If you hold only the Claude Ship Admin permission, ask an Owner to add the credits.